Fifteen tools for location work appear together in a single Claude marketplace listing. Two handle geocoding (tomtom-geocode and tomtom-reverse-geocode), and seven concern search (tomtom-fuzzy-search, tomtom-poi-search, tomtom-nearby, tomtom-poi-categories, tomtom-area-search, tomtom-ev-search and tomtom-search-along-route). Four cover routing and traffic (tomtom-routing, tomtom-reachable-range, tomtom-ev-routing and tomtom-traffic), while the last two are for maps and visualization (tomtom-dynamic-map and tomtom-data-viz). All 15 belong to the TomTom Maps plugin for Claude.